Getting 95 of 100 test tickets right is a sample passing mark for a support ticket router built on Claude. Spending half as much per ticket as the existing routing method, averaged over 100 tests, is another. Those two values are example evaluation thresholds: the 95 percent figure applies to accuracy, meaning that the predicted intent matches the actual intent, and the 50 percent average reduction applies to cost per classification.